If many clients need to follow the same session on self-hosted Claude Managed Agents, the cap on open event streams may come into play. Each server accepts 64 streams by default for a session and its threads, and answers the next request to open one with a `429` error. To allow more, raise `limits.max_streams_per_session` (`CMA_LIMITS__MAX_STREAMS_PER_SESSION`), or give it `0` to remove the cap.